**Q: Can I hot-swap the proxy setting on the dispatcher while it's up? Self-hosted Claude Managed Agents, Kubernetes, prepping an upgrade from 0.16.0.**

Don't. The dispatcher is the component that manages sandboxes in a Kubernetes deployment of self-hosted Claude Managed Agents, and it can delete your sessions' files if its proxy changes while it is running. Changing its `ANTHROPIC_BASE_URL` on a live dispatcher carries the same risk.

Stop the dispatcher before you touch either setting. The "Stop running work" part of the upgrade procedure, followed through step 3, stops the dispatcher along with its sandboxes. Your servers stay up during this. Test the new proxy or address, apply the settings, and only then bring the dispatcher back.